**Q: Which Claude product did Canva roll out to its staff, and was it only for the engineers?**

Canva gave its teams Claude for Work, which Anthropic's customer story lists under the Enterprise plan, and its use went well beyond engineering. Canva is a design and collaboration platform in the Asia Pacific region with over 5,000 employees. By Anthropic's account, the rollout led to rapid demand and widespread adoption across the organization, and Claude quickly became a popular "go-to" tool. The story describes the people using it as ranging from engineers to product managers, with teams across the company turning to Claude to bring their ideas to life.